"Why does my pause branch never fire?" asks the author of a moving company's quote bot. Claude had asked to read a city's parking-permit page and to call the company's `truck_availability` function together. The page read came back unfinished, so the author expected the response to be marked as paused.

The Claude API labels that response `tool_use`. Whenever Claude stops to call client tools, meaning tools that your own code runs, `stop_reason` is `tool_use`, even when a `server_tool_use` block for an Anthropic-run tool like `web_fetch` sits unexecuted in the same `content`. A response with a client `tool_use` block awaiting an answer never carries `pause_turn`.

The bot should therefore route this case through its `tool_use` branch: run `truck_availability`, then reply with a user message containing only the `tool_result` block, keeping the same `tools` array.